A weather data startup keeps Claude's plugin list in a config file, and someone adds a friendly `comment` field plus a plugin written by its display name. The next sync comes back `400` with no error code, and the job retries it unchanged all afternoon.

What the Claude Tag API (beta, Claude Enterprise organizations only) needs here is a correction. A `400` without a code means that the input is invalid, or that the operation doesn't apply to this channel, workspace, Bundle or organization. The message names what to fix.

Both edits are invalid in a request for a Claude Tag Bundle: a plugins request can't contain an unknown field, and an added plugin entry has to be a plugin ID. A repository entry in none of the accepted repository entry forms is rejected the same way. The developer logs the message, fixes the file and sends the corrected request.